A hotel chain on Claude Enterprise owns a revenue-forecasting plugin that it wants to pilot with the pricing team before opening it to all staff. The developer running the rollout would rather script each stage than ask an administrator every time.

The Plugins API's installation settings control who can use an organization-owned plugin. Three endpoints cover them:

```
GET    /v1/organizations/plugins/{plugin_id}/installation_settings
POST   /v1/organizations/plugins/{plugin_id}/installation_settings/{target}
DELETE /v1/organizations/plugins/{plugin_id}/installation_settings/{target}
```

`GET` reads the current settings. `POST` sets one for the whole organization or for one group, and `DELETE` removes either kind. Her script reads the present state, sets a setting for the pricing group, and at launch sets the organization-wide one and removes the group's if it is no longer wanted. The Enterprise Admin API key needs `read:plugins` for the read and `write:plugins` for the changes.